**Authenticating every OpenAI SDK request to Claude**

Credentials are among the things that change when an OpenAI SDK starts calling Claude through the compatibility layer. The OpenAI key is swapped for a Developer API key from the Claude Console. Whether anything else is needed depends on the key's scope. For personal keys and service account keys scoped to the organization, each request also has to include an extra header, which can be configured once as a client default. That header is `anthropic-workspace-id`.